Under the clinical-trial-protocol skill in Anthropic's anthropics/healthcare repository, a participant who is lost to follow-up (LTFU) triggers both reporting and analysis rules. The sponsor is notified, and the institutional review board (IRB) receives a report per IRB requirements. For analysis, the participant remains in the intent-to-treat (ITT) population, data up to the last contact are used, and missing data are handled per the statistical analysis plan.